**Short-lived API tokens for the Tunnels API**

Short-lived API tokens minted from your own identity provider let the tunnel software in your network call the Tunnels API. It then retrieves the tunnel token and creates and registers a CA certificate with no manual steps. MCP tunnels on Claude Platform (research preview) call this mode programmatic access, and it is the recommended choice. It rests on Workload Identity Federation, so you must be allowed to manage federation rules and have both a registered OIDC issuer and a rule with the `workspace:manage_tunnels` scope.